A procurement lawyer suspects that the AI terms his company actually signed differ from the positions his team says it holds. He wants to know whether handing over the contracts during setup would bring that out.

The cold-start-interview skill in the ai-governance-legal plugin (Anthropic's claude-for-legal repository) tells Claude what to extract from the seed documents, the policy, assessment, agreements and lists that a team supplies. Claude is to pull out policy commitments and prohibitions, vendor positions, the structure of the impact assessment, and lists of approved and prohibited tools. For vendor positions, the skill specifically tells Claude to note gaps against the team's stated positions, which addresses the lawyer's concern.

Once the practice profile is written to `~/.claude/plugins/config/claude-for-legal/ai-governance-legal/CLAUDE.md`, the skill shows a summary and offers a first task.